# Rollout retrospective: four surprises with thinking titles

A team added thinking titles, the beta status lines that the Claude Messages API streams during reasoning, to a code-explanation tool. Four problems came up in testing.

**A 400 error on the first attempt.** The request set `thinking.display` to `"titles"` and nothing more. The API returns a 400 error for `"titles"` when the beta header is absent. Adding `thinking-display-titles-2026-12-01` to every request resolved it. The team also noted that the feature is eligible for zero data retention, with restrictions for Covered Models.

**No titles from one route.** That route made a non-streaming call. Getting titles takes streaming, the `"titles"` display value and the beta together, and a request that can't get titles has `"titles"` treated as `"omitted"`. The route was converted to stream.

**A 400 error on one deployment only.** The failing deployment called Claude Sonnet 4.6 through Amazon Bedrock's `bedrock-runtime` endpoint, where Claude 4.6 and earlier models might reject the titles header. The remedy there is to omit the header and select another display value. The feature is otherwise in beta across the Claude API, Amazon Bedrock, Claude Platform on AWS, Claude Models on Google Cloud (Anthropic managed and Google managed) and Microsoft Foundry.

**A blank status bar on a correct request.** The interface assumed that each thinking block would bring at least one title. A block can have none, just as it can have several. The bar now shows the tool's own spinner from the start and swaps in a title when one arrives.